Auto, the model router for Claude Enterprise, can be used in place of other model controls, such as defaulting everyone to a smaller model or restricting access to frontier models. Anthropic says Auto isn't designed to cost less than those controls. What it does, by Anthropic's account, is help an organization direct frontier model spend to the work that benefits most.